Some approved AI use cases reach the use case registry by direct entry, without passing through an AI Impact Assessment (AIA). For any such entry made after the previous sweep, Claude is told to verify whether the company's AI policy reflects the approved category. This registry check is one of the steps in the sweep mode of policy-monitor, a skill of the ai-governance-legal plugin in the GitHub repository anthropics/claude-for-legal.